`cowork_session_updated` is an activity type in the Claude API's Compliance API, and it means that a Cowork session was updated. The `activity_types[]` filter of `GET /v1/compliance/activities` accepts it, along with four basic Claude Design types. `design_project_created` and `design_project_deleted` mark a project's creation and deletion. `design_project_updated` means the project's metadata was updated. `design_project_version_restored` means the project's working tree was rolled back to a previously saved version, which replaces its current files with that version's files.

```
GET /v1/compliance/activities?activity_types[]=cowork_session_updated
```